**cookbook-audit: setup anti-patterns**

The cookbook-audit skill in Anthropic's claude-cookbooks repository names four anti-patterns in a notebook's setup:

- Noisy pip install output without `%%capture`.
- Multiple separate pip install commands.
- Setting a key through `os.environ` instead of using dotenv.
- Hardcoding model names throughout instead of using a `MODEL` constant.

The third one looks like this:

```python
os.environ["API_KEY"] = "your_key"
```

The skill prefers a clean setup with grouped installs, dotenv, and constants.